**Q: How do I give the Browser Toolset Quickstart a task, and is there a help flag I can check first?**

Pass the task on the command line of the quickstart's `run` script (anthropics/claude-quickstarts, `browser-toolset` folder):

```bash
python run.py "Open example.com and tell me the heading"          # Python
npm run start -- "Open example.com and tell me the heading"       # TypeScript
```

The script prints each of the model's messages as it arrives: its tool calls first, then its final answer. The whole command line is treated as the task. Help depends on the language. `run.py` answers `--help` itself, but `run.ts` reads no options, so in TypeScript even `--help` is sent to the model.